**A gateway requirement that reaches all Claude Desktop sessions**

Some LLM gateway requirements for third-party (3P) Claude Desktop deployments matter only for particular cases, such as models marked as supporting 1M tokens or models with preserved thinking. One of them is not limited to a model or a feature: each session depends on it, in the Claude tab and in the Code tab alike. That requirement is that the gateway implements the Messages API, whose endpoint for messages is `POST /v1/messages`.